**`memory_toolset_20261030`: reading tools and writing tools**

`memory_toolset_20261030` is the toolset that lets a Claude Managed Agents agent on Amazon Bedrock (beta) read and write the memory stores attached to its session. Its seven tools fall into two groups. `memory_list`, `memory_read` and `memory_search` read. `memory_write`, `memory_str_replace`, `memory_append` and `memory_delete` write. A thread is offered a memory tool only when its own agent's toolset entry enables that tool and the session has a `memory_store` resource. The four writing tools have one more condition: a store must be attached `read_write`.